**Is there an Anthropic course on using Claude for research, and how long does it take?**

Claude Academy offers AI Fluency for Scientists, which is currently in beta. It is a structured program that teaches working scientists how to approach their work in an AI-fluent way. The course has 40 lessons and takes about 3 hours in total. Each lesson runs 2 to 7 minutes, so you can fit a few into a short break, and most of them are hands-on exercises that you carry out in Claude itself. One thing to know before you start is that the course does not award a completion badge.